Showing the Claude API's own explanation of an error, or recording which request failed, needs no parsing of the response in Python. With the latest Anthropic SDK, the exception object carries both values. The `request_id` is read from `e.request_id`, and the `error.message` text is read from `e.api_message`. Below, `EnforcedSpendLimitReachedError` covers the monthly spend cap and `RateLimitError` covers any other 429.

```python
client = anthropic.Anthropic()

try:
    client.messages.create(
        model="claude-opus-5-6",
        max_tokens=1024,
        messages=[{"role": "user", "content": "Name three rivers"}],
    )
except anthropic.EnforcedSpendLimitReachedError as e:
    print(e.api_message)  # error.message
except anthropic.RateLimitError as e:
    print(e.request_id)  # request_id
```